**After a desktop sequence breaks partway, is it my code's job to work out the recovery steps, or does Claude handle that?**

Claude does the replanning, and your code supplies the facts it needs. With `computer_toolset_20260801` on the Messages API, you answer every `tool_use` block of the batch (the group of actions returned in one response): normal results for actions that worked, `is_error: true` with a description for the one that failed, and `is_error: true` with `Not executed: an earlier computer action in this turn failed.` for those you skipped. From these `tool_result` blocks, a supporting model such as `claude-opus-5-6` reads which actions succeeded, which failed and which never ran, then replans on its next turn. That makes a specific failure description worth writing.